`message-threads-2026-08-12` is the beta header for message threads, which the Messages API added on November 2, 2026. With a thread, the API kept the conversation on the server and each later request sent only the new messages. Long conversations and agent loops got smaller requests and a lower time to first token as a result. Threads were short-lived: one expired 5 minutes after its last request and was deleted no more than 1 hour after its last use.